**Q: I've planned my own sales weeks for years, so I want specifics. How does Badger's automatic planner decide which customers I see first, and does it respect meetings I've already booked?**

The feature is called the AI Route Planner, part of Badger AI in the Badger Maps field sales platform. According to the Badger Maps (Standard) listing in the Claude marketplace, it analyzes your accounts and builds your entire week automatically. It prioritizes stops by three criteria: last visit date, follow-up status and opportunity size. As for booked meetings, the listing says the week is built around the existing meetings in your calendar. Badger Maps summarizes the feature as "Your optimal week, built automatically."